To have Claude find a spreadsheet by name or create a new one, a user connects Google Drive in addition to Google Sheets. Linking is the basic way of pointing Claude at a file: it works on spreadsheets whose links the user provides. This arrangement is described in the Claude marketplace listing for the Google Sheets plugin.